**The `language` setting and session titles in Claude Code**

The `language` setting in Claude Code can pin session titles to one specific language. It matters because of a change in version 2.1.176, released June 12, 2026, which started generating each session title in the language of the conversation. Setting `language` fixes the choice instead of letting it follow the conversation.